A production supervisor wants the morning numbers to show what a stopped machine cost in dollars, and she suggests Claude just multiply out the labor and overhead figures it already has. The `onboarding` skill in the Claude for Manufacturing plugin says that downtime cost per hour is asked, never derived. Working it out from labor and burden understates it, because that leaves out lost contribution and the cost of the missed commitment. The plant's own figure is also the one it will defend in a production meeting.

Claude therefore asks her directly for what an hour of downtime costs, explaining that this value lets the morning report price a stoppage in dollars instead of minutes. If the plant has no such figure, it becomes a placeholder and a row on the gaps list, like any other missing item.